**Reading a task's state with `tasks/get` in the MCP Tasks Extension**

SEP-2663, the Tasks Extension proposal for the Model Context Protocol (MCP), lets a server answer a `tools/call` request with an asynchronous task handle instead of a final result. The proposal was created on 2026-04-27 and has Final status. It records the design as accepted, and the current MCP specification is the authority for requirements.

A client asks about a task through the JSON-RPC method `tasks/get`. Its only parameter is the task's identifier:

```typescript
interface GetTaskRequest extends JSONRPCRequest {
  method: "tasks/get";
  params: {
    /** Identifier of the task to query. */
    taskId: string;
  };
}

type GetTaskResult = Result & DetailedTask;
```

`DetailedTask` is a union with one variant per status. The server MUST check the task's status and return a `Task` object in the matching form:

| Status | Additional payload |
| - | - |
| `working` | None |
| `input_required` | `inputRequests` |
| `completed` | `result`, holding the final result |
| `cancelled` | None |
| `failed` | The error that occurred during execution |

The `inputRequests` field is defined by Multi Round-Trip Requests. It MUST list every outstanding server-to-client request that has to be fulfilled before the task can proceed, so a single poll shows the client everything the task is waiting on.

The `resultType` discriminator on a `tasks/get` result MUST be `"complete"`, whatever the task's status is. The value `"task"` belongs to `CreateTaskResult`, which a server returns in place of a request's standard result. A `GetTaskResult` is the standard result of `tasks/get`, so a response can correctly carry `resultType: "complete"` together with `status: "working"`.